A backend engineer discovers mismatched types only when the evening build fails, hours after the change was made in Claude Code. His company has a TypeScript frontend and a Python API, and he wants to hear about such mistakes sooner.

Type checking hooks address this. A hook is a command that runs automatically in response to a Claude Code event, and the claude-automation-recommender skill in the claude-code-setup plugin recommends one for each language.

When `tsconfig.json` exists, the skill recommends a PostToolUse hook that runs this command to catch type errors immediately:

```
tsc --noEmit
```

For Python, it looks for `mypy.ini`, `pyrightconfig.json` or a `pyproject.toml` with mypy. On finding one, it recommends a PostToolUse hook for type checking with mypy/pyright, to catch type errors in Python. His frontend has `tsconfig.json` and his API has `mypy.ini`, so each project matches a pattern.